A travel-planning bot retries whenever Claude returns a blank reply, sending the empty response back unchanged up to five times. Each attempt comes back blank.

In the Claude Messages API, an empty response with `stop_reason: "end_turn"` typically means Claude has determined that its turn is complete, so an unmodified retry doesn't help. Fix the message structure first by removing text blocks placed right after tool results. If empty responses persist, the last resort is a continuation prompt in a new user message. In Python:

```python
def handle_empty_response(client, messages):
    response = client.messages.create(
        model="claude-opus-5-6", max_tokens=1024, messages=messages
    )

    if response.stop_reason == "end_turn" and not response.content:
        messages.append({"role": "user", "content": "Please continue"})

        response = client.messages.create(
            model="claude-opus-5-6", max_tokens=1024, messages=messages
        )

    return response
```

Skip this prompt if the bot uses async tools and a tool call is still running.